**Q: We pushed new plugins to the Git repo that I added as a marketplace in Cowork. Do I need to remove the marketplace and add it back to see them?**

There's no need to re-add it. A Cowork marketplace backed by a Git repository gives you two ways to get the latest plugins from that repository.

To pull them on demand, select **Check for updates** on the marketplace. If you'd rather not do that by hand after each change to the repository, turn on **Sync automatically** for the marketplace instead. Plugins from the repository appear alongside those from other marketplaces, and you install them by selecting one and clicking **Install**.